**Handling Stytch public tokens and secrets through an AI assistant**

Five tools cover the public tokens and secrets of a Stytch Project. An assistant creates a public token with `createPublicToken`, fetches all of them with `getAllPublicTokens` and removes one with `deletePublicToken`. Secrets get a smaller pair, `createSecret` and `deleteSecret`, and the tool list includes no counterpart that retrieves all secrets. These five tools are part of the Stytch MCP Server, which the Stytch plugin in the Claude marketplace provides.